**I thought an LLM integration always had to go fetch its own input. Does a Claude router really have to keep asking Zendesk for tickets?**

It doesn't have to. A support ticket system such as Zendesk can act as the trigger. In the push-based approach, the ticket system starts your code by sending a webhook event to your routing service, and that service classifies the ticket's intent with Claude and routes it. No schedule is involved on your side. Fetching on a schedule is the separate pull-based approach. Letting the ticket system do the triggering is more web-scalable, though you need to expose a public endpoint, and it depends on the APIs that your ticketing system makes available.